**If nobody used Claude on a given day, does the usage report skip that day? I need to know whether to fill gaps in my chart.**

You don't need to fill them. The Claude API's legacy `GET /v1/organizations/usage_report/messages` endpoint returns a `data` array with one time bucket per `bucket_width` interval, including intervals with no usage, and those have an empty `results` list. Buckets are ordered oldest first, and a page holds at most `limit` of them. Each bucket carries an inclusive `starting_at` and an exclusive `ending_at` in RFC 3339 format. A quiet day looks like this:

```json
{
  "starting_at": "2025-08-01T00:00:00Z",
  "ending_at": "2025-08-02T00:00:00Z",
  "results": []
}
```

New integrations should use `GET /v1/organizations/analytics/usage`, since this endpoint is legacy.